First-contact resolution rate and escalation rate are success criteria for support ticket routing that apply with Claude or without an LLM. First-contact resolution rate is the share of tickets solved in the first interaction with the customer; industry benchmarks typically run from 70 to 75 percent, and top performers reach 80 percent or higher. Escalation rate shows how often tickets must move up to higher support tiers. Strive to keep it below 20 percent, while best-in-class systems achieve 10 percent or less.